Reauthentication on first-party Claude Managed Agents (beta) can become necessary once a session is several days old. This matters for an MCP Task, which is an MCP call that can run beyond the usual MCP tool time limit in a session with async tools. When reauthentication is required before the task ends, the session goes idle with an error and the script doesn't receive the result. For that reason, start long MCP Tasks in a new session.